`aio-insights-query-opportunity`, included in Automations.app's AEO & AI Overview Optimizer plugin in the Claude marketplace, prioritizes editorial opportunities. The listing names what it draws on: supplied Search Console Insights generative AI query groups, impression-share buckets and business relevance. The skill is described as doing this prioritization without inventing exact search volumes.